A security engineer at a logistics company learns that colleagues will start using an AI assistant inside their spreadsheets, documents, slides and email. He asks how his team would see that activity.

Anthropic's December 16, 2026 post "Advancing Claude for Microsoft 365" gave two routes for the Claude add-ins, which are Claude for Excel, PowerPoint, Word and Outlook. The first is review: a security team can review add-in sessions through the Compliance API. The second is streaming: the team can send activity to the organization's own OpenTelemetry collector, which receives the stream. If the engineer's company has such a collector, add-in activity can go there. Anthropic describes both controls as part of Claude Enterprise plans, so the engineer should first confirm that his company is on one.